`waitForJoinCallback()` is one of two checks that decide whether a join attempt succeeded in `joinMeetingWithRetry`, the meeting-join retry function from the Zoom plugin's Linux transcription bot guide (anthropics/knowledge-work-plugins). The other check is the `SDKError` value returned by the Zoom Meeting SDK call `meeting_service->Join(join_param)`, which must be `SDKERR_SUCCESS`. The function returns true only when both checks pass.

```cpp
SDKError err = meeting_service->Join(join_param);

if (err == SDKERR_SUCCESS && waitForJoinCallback()) {
    std::cout << "[JOIN] Success!" << std::endl;
    return true;
}
```